Whether a contract's overall risk allocation and commercial terms are balanced is the last of five matters Claude takes up in a clause-by-clause analysis. Leading to it are four earlier steps: identifying what type of contract it is, determining which side the user is on, reading the whole document before flagging issues, and comparing each material clause with the organization's playbook position. This five-part process comes from review-contract, a skill in the Legal Productivity Plugin that Anthropic publishes in anthropics/knowledge-work-plugins.